A developer building a research agent for a wealth adviser has a design question. The adviser pays for some market datasets and not others, and the developer wonders whether she must hard-code a list of which ones the agent may use.

With viaNexus vAST, the financial data server listed in the Claude marketplace, that check happens on the provider's side. vAST (viaNexus Agentic Service Technology) enforces row-level permissions server-side, which means access is controlled down to individual rows of data by the server and not by the client. As a result, agents automatically discover and query only the datasets authorized by the user's subscription. The adviser's agent finds the datasets that the adviser subscribes to and does not query the rest. viaNexus says this arrangement guarantees institutional-grade license compliance, and that guarantee is the company's own claim.